**Is there a quick checklist I should go through before I start using the Zoom MCP server with the Zoom plugin for Claude?**

Yes. The partner-built Zoom plugin ships a runbook titled "5-Minute Preflight", a short diagnostic checklist meant to be run before you use the Zoom MCP server. It lives in Anthropic's knowledge-work-plugins GitHub repository at `partner-built/zoom-plugin/skills/zoom-mcp/RUNBOOK.md`.

The checklist asks four questions in order. First, is the token exported for the bundled connector? Second, does tool discovery work, meaning the client can see the server's tools? Third, does the token carry the correct OAuth scopes? Fourth, are Zoom's AI Companion features enabled on the account?